When an organization suspects that its Claude Enterprise MCP tunnel has been compromised, the party to tell is its Anthropic account team. Sending that notice is the customer's job. Accountability for whatever passes through the tunnel, covering all content and all traffic, rests with the customer too. Both duties sit on the organization's side of the tunnel's shared responsibility model.